**I'd like our merge gate to block only on things that would actually drop a plugin from the marketplace. Which part of the validation report do I key on?**

Key on `valid`. In a `plugin_marketplace_validation_report` from the Claude Enterprise Plugins API, it is `true` when `marketplace.json` is well-formed and `plugin_errors` is empty. Warnings never turn it `false`.

`plugin_errors` names the plugins a synchronization would skip, each as `{name, error, error_code}`. A plugin with a top-level `bin/` directory, for example, appears with `marketplace_sync_bin_directory_not_allowed`.

`plugin_warnings` has a nested shape, `{name, warnings: [{message, error_code}]}`. Unknown top-level keys in `plugin.json` land there as `marketplace_sync_plugin_unrecognized_keys`. Print those entries for the author and let the merge proceed.